**Worked Example: Claude Code and a Production Bug**

In its article on the benefits of agentic coding, Anthropic uses a production debugging scenario to show how an agentic system, an AI agent that carries out whole development tasks autonomously, handles a problem without an obvious solution path. The sequence it describes for a system like Claude Code runs as follows.

1. The agent analyzes the error report.
2. It searches the relevant log files.
3. It traces the issue across multiple services.
4. It identifies the root cause, which in this scenario lies in a shared library.
5. It generates a fix that doesn't break dependent systems.
6. It creates test coverage for the edge case.
7. It prepares a pull request with detailed documentation.

Suppose the first hypothesis about the cause turns out to be wrong. According to Anthropic, the agent pivots to alternative explanations rather than stopping. This is where it departs from traditional development automation, which depends on predetermined scripts that map every step in advance and break when assumptions change. An agentic system assesses the task dynamically, chooses tools from context, evaluates what it finds and adjusts its strategy after a failed approach.

The same article argues that agents also catch problems as code is written, because they analyze every change against established patterns and best practices. Anthropic lists four kinds of issue that a developer might overlook and an agent can identify: race conditions in concurrent code, memory leaks in long-running processes, security vulnerabilities in input handling, and N+1 query patterns that degrade database performance.